A data analyst helping during an outage sees one number climbing, the share of card payments that fail, and is asked what is causing it. That number alone cannot say. The fictional card-declines triage reference in Anthropic's `anthropics/oncall-kit` repository, a sample guide for a made-up web shop, has a fourth check called "Read declines honestly." It says to go to `logs` and sample 20 decline reasons, because issuer declines, gateway errors and the shop's own risk rejections "are three different incidents." The example's correlation table sends them in different directions: an issuer-side event calls for comms to support, an over-matching risk rule for a proposed rollback, and gateway 5xx errors alongside a checkout deploy for the deploy-rollout class. The analyst would pull 20 reasons and sort them into those three groups before naming a cause.